An admin who wants no Claude Desktop SSH sessions at all, for users signed in with a Claude account, uses the approved-host list and leaves it empty. In Claude Code's managed settings, that means giving the `sshHostAllowlist` key the value `[]`:

```json
{"sshHostAllowlist": []}
```

Each managed source that the organization uses needs this value, including server-managed settings if they are delivered and the settings on every user's computer.